**Inherited a script mixing a user filter with an update-time bound. What replaces it?**

*It watches several people's claude.ai chats for changes through the Compliance API, and a code comment says it stops working in 2026.*

The comment is right. On the Claude Enterprise chat list, combining `user_ids[]` with any `updated_at.*` bound is deprecated, and it is rejected with a 400 error after September 22, 2026.

To keep a set of custodians (the named users you track) current by update time, drop `user_ids[]`, run the organization-wide walk with `order_by=updated_at`, and select their chats from the results. Each listed chat includes a `user` object with an `id`. The user-filtered listing remains the right tool for exports ordered by `created_at`.